**I'd love my agent to work with GitHub and Asana, and probably more services later. Where do those connections go, and will I hit a ceiling?**

In Claude Managed Agents, those connections go in the optional `mcp_servers` array that you pass to `agents.create()`. Each entry is a connection to an MCP server, which gives the agent standardized third-party capabilities, and GitHub and Asana are typical examples. One agent can have at most 20 servers, and every server in the array needs a unique name, so two entries cannot share one. MCP tools are a related but separate setting: they appear as the `mcp_toolset` kind in the agent's `tools` array.